**Why playback adherence can be configurable**

Recorded workflows differ in how closely Claude needs to follow them. Length is a second concern: a very long demonstration uses a significant number of input tokens, which ultimately worsens latency and raises cost. In response, Anthropic's computer and browser use best-practices article of May 13, 2026 suggests letting the playback context prompt state how tightly to adhere to the recording. The options it lays out are Strict, Adaptive and Goal-oriented, the three modes of what it calls a strictness parameter.